An administrator named her company's plugin marketplace `org`. The checker showed no errors, but staff who use Claude Desktop can't get the marketplace.

Claude Desktop has its own naming rules. It reserves the marketplace names `org`, `org-provisioned`, and `unknown`. It accepts marketplace and plugin names only when they use letters, digits, `.`, `_` and `-`, start with an alphanumeric character, and are at most 128 characters long. A bad marketplace name makes Claude Desktop reject the marketplace, and a bad plugin name makes it drop that entry.

In Claude Code, `claude plugin validate <path>` reports these Claude Desktop problems only as Warnings, such as `Marketplace name "x" is reserved in Claude Desktop` and `Plugin name "x" is not accepted by Claude Desktop`. She changes `name` in `marketplace.json` to `acme-plugins` and treats any Warning that mentions Claude Desktop as something to fix.